**Are the five-hour and weekly limits the only caps on Claude Pro?**

*I rely on Claude for daily work and want to know whether staying under those two guarantees access.*

It doesn't. Beyond the five-hour limit and the weekly usage limit, Anthropic may apply additional usage limits to the Claude Pro plan to manage capacity and ensure fair access for all users. These are at Anthropic's discretion and can take forms such as weekly and monthly caps or limits on model and feature usage. Anthropic also doesn't guarantee uninterrupted service, even though Pro includes priority access to Claude during high-traffic periods.